**Claude Tag: handing off a change and subscribing in one message**

Claude Tag, which lets Claude work from Slack with the GitHub repositories an admin granted to a channel, accepts a combined request. One message can assign a code change, state a definition of done (the conditions that mark the task finished), and tell Claude to subscribe to the pull request it opens. This example names the repository first and closes with the subscription:

```text
@Claude in acme/data-pipeline, the deprecation warnings in the export module still reference the removed legacy-dates option. Remove the stale warnings and open a draft PR. Done means CI is green and the PR links back here. Then subscribe to your own PR, and when CI finishes or a review arrives, post here and tag me if anything failed.
```